**What ties an agent to the things it needs to run on its own**

For an agent to run autonomously in Managed Agents (beta, Claude API), it has to be paired with an environment, credentials and initial events, and optionally with a schedule. One example is an agent that compiles yesterday's orders into a report every weekday morning. The resource that holds these bindings together as one configured instance of the agent is called a deployment, and its object type is `BetaManagedAgentsDeployment`.